The accumulator helper shipped in the Python, TypeScript and Go SDKs implements the accumulate-and-reconcile pattern for Claude Managed Agents live previews. That pattern collects `event_delta` text in a scratch buffer keyed by `(event_id, index)` and replaces it with the buffered `agent.message` when that arrives. In other SDKs, developers apply the pattern manually to the generated event types.